For an hour, a developer at a used-instrument marketplace has been printing more and more of an error response, hoping it will explain why the guitar-appraisal service on OpenShift cannot sign in to the Claude API. The output stays the same: status `401`, type `authentication_error`, message `Authentication failed`.

More logging will not reveal the cause, because this response is opaque. The service uses Workload Identity Federation (WIF), which exchanges the pod's projected Kubernetes token for an Anthropic access token, and the reason an exchange was denied appears in the Claude Console. Open the authentication history page:

`https://platform.claude.com/keys/workload-identity?tab=history`

Read the deny reason there before changing anything. The most common Kubernetes-side cause is a JWKS key mismatch; for an issuer in `inline` mode, refetch the keys with `kubectl get --raw /openid/v1/jwks` and update the issuer.